The path `/anthropic/v1/agents` is the agent collection in the beta Bedrock API of the Claude Platform. A `POST` to it is Create Agent, and a `GET` is List Agents. Adding an agent's identifier gives the path for one agent, where `GET` is Get Agent and `POST` is Update Agent.

```
POST /anthropic/v1/agents
GET  /anthropic/v1/agents
GET  /anthropic/v1/agents/{agent_id}
POST /anthropic/v1/agents/{agent_id}
```